**How to Move Large Zoom Recordings Without Memory Problems**

The Recording Download Pipeline in the partner-built Zoom plugin for Claude, published in anthropics/knowledge-work-plugins, copies Zoom cloud recordings to your own storage. For large files it combines a streamed download with an upload method suited to the destination.

**1. Stream the download.** The plugin uses streaming to avoid memory issues, and it sets both axios size options to `Infinity` to allow large files:

```javascript
const response = await axios({
  method: 'GET',
  url: downloadUrl,
  headers: { 'Authorization': `Bearer ${accessToken}` },
  responseType: 'stream',
  maxContentLength: Infinity,
  maxBodyLength: Infinity
});
```

**2. Track download progress.** Read the total size from the `content-length` response header, add each chunk's length as `data` events arrive, and divide the running count by the total.

**3. For very large files going to S3, upload in chunks.** The example's `Upload` uses `queueSize: 4`, meaning four concurrent part uploads, and parts of 10 MB. The `httpUploadProgress` event reports how much has been sent. Here `s3` is an `S3Client`, `key` is the object key and `stream` is the download stream:

```javascript
const upload = new Upload({
  client: s3,
  params: { Bucket: 'your-bucket', Key: key, Body: stream },
  queueSize: 4,
  partSize: 10 * 1024 * 1024
});
upload.on('httpUploadProgress', (progress) => {
  console.log(`Upload progress: ${progress.loaded}/${progress.total}`);
});
await upload.done();
```

**4. For Google Cloud Storage, make the write resumable.** With `@google-cloud/storage`, pipe the download into `bucket.file(filePath).createWriteStream()` and set `resumable: true`, which the plugin flags as important for large files. Its example wraps this in a promise that resolves with the `gs://` path on `finish` and rejects on `error`.